**Q: What will the write-up from the employment-legal handbook skill actually look like when it lands on my desk?**

The output template of the `handbook-updates` skill in Anthropic's employment-legal plugin is headed `## Handbook Update: [Section name]` and has five parts: the change diff, a cross-reference impact table, a state supplement impact table, a promise check and a ready-to-publish checklist. The two tables use these columns:

```markdown
| Section | References changed section | Still accurate? | Fix needed |
| State | Current supplement | After change | Action |
```

A state supplement is a state-specific addition that modifies a handbook section. Its status after the change is still valid, obsolete or needs update, and the action is none, update or new supplement needed. The promise check flags any reduced benefit.